# Design note: network paths between Claude Code and GitHub Enterprise Server

A company that runs GitHub Enterprise Server (GHES) behind a firewall has to think about where connections to the instance come from. Claude Code supports GHES on Team and Enterprise plans, and two paths are worth keeping apart.

**Connections from Anthropic.** Automated pull request reviews from Code Review and Anthropic-hosted cloud sessions connect from Anthropic's outbound IP addresses. Those addresses are outbound from Anthropic's side and arrive as inbound traffic at your firewall. A timeout in a review or in a hosted session is therefore a reason to confirm that the firewall lets these addresses open inbound connections to the GHES instance.

**Connections from a self-hosted environment.** When a session in a self-hosted environment fails to clone, the relevant path begins at that environment's runner. Check that the runner is able to reach the GHES instance.

**What the connection test says about the first path.** Testing the GHES connection can report on a second test, and that one connects in the same manner as Anthropic-hosted cloud sessions. Suppose that a network team allowed only part of Anthropic's address list. The result could be this message:

```
Connection test passed, but a second test failed.
```

A passing first test does not show that the firewall rules are complete, because the second test may use other addresses than the first one used. For an instance behind a firewall, the remedy is to allow every one of Anthropic's outbound IP addresses.